The system prompt for Hassan's customer support agent is carefully tuned, and he dislikes appending a growing list of playbooks to it. His agent already has a tool whose only job is loading a playbook by name.

Since the playbooks are Agent Skills, he can move the skill catalog (the names and descriptions of available skills) into the description of that dedicated skill-activation tool, for example one called `activate_skill`. The system prompt stays clean, and discovery is coupled with activation: the model learns which skills exist from the same tool that loads them. Both common placements work. A labeled section in the system prompt is simpler and more broadly compatible, while embedding the catalog in the tool description is cleaner when the agent has a dedicated activation tool, as Hassan's does.